To see which parts of a plugin template still await an organization's real values, Claude searches the plugin's `.md` and `.json` files for words that start with two tildes:

```
grep -rn '~~\w' /path/to/plugin --include='*.md' --include='*.json'
```

These `~~`-prefixed words are placeholders, or customization points. One such placeholder, `~~your-team-channel`, might become `#engineering`, and `~~Jira` might become `Asana`. The command and both examples belong to the cowork-plugin-customizer skill in Anthropic's cowork-plugin-management plugin.